**Which release removed `top_p`, `top_k`, and `temperature` from Python Messages methods?**

Developers looking for `top_p`, `top_k`, or `temperature` on the Messages methods of the Anthropic Python SDK may be on a version that no longer has them. The tool runner's client-side `compaction_control` and the legacy Text Completions API disappeared in the same cleanup of long-deprecated features, and the release also needed Python 3.10 or later. All of this came with v1.0 of the Python SDK, released on August 20, 2026.